After finishing the hosted half of her listing, Ingrid, a freelance developer, copied the line `"type": "streamable-http"` into the npm half and changed the value to `"stdio"`. She wants to confirm that both halves state the transport, the way a client communicates with a Model Context Protocol (MCP) server, in the same place.

They differ in the MCP Registry's sample `server.json` that combines both installation methods (the Registry is in preview). The `remotes` entry sets its transport with a direct `type` property:

```json
{
  "type": "streamable-http",
  "url": "https://email.example.com/mcp"
}
```

The npm `packages` entry uses a nested `transport` object, alongside `registryType`, `identifier` and `version`:

```json
{
  "registryType": "npm",
  "identifier": "@example/email-integration-mcp",
  "version": "1.0.0",
  "transport": {
    "type": "stdio"
  }
}
```

Ingrid moves `"type": "stdio"` inside a `transport` object in her package entry and leaves the remote entry's `type` where it was.